**Non-interactive runs ignore most stored permission modes in Claude Code**

A conversation that ended in `auto`, Manual or `bypassPermissions` doesn't carry that permission mode into a non-interactive resume. Claude Code treats the run like any new `claude -p` run when choosing the mode. This is the behavior of `claude -p --resume` and `claude -p --continue` whenever the conversation is loaded from its transcript.

Only plan mode can carry over. On Claude Code v2.1.246 or later, a session that ended in `plan` returns to it under a set of conditions, which include passing `--permission-prompt-tool` and omitting `--fork-session`. If any condition fails, the new-run mode applies.